`Working` is one of the states that Claude Code's agent view (research preview) shows for a background session, alongside groups such as Needs input and Completed. Version 2.1.205 changed when a session returns to it. A turn with no readable text began leaving the session's previous state in place instead of flipping it back to `Working`.